# Worked example: which tool `_meta` reaches a TypeScript Agent SDK application

A Model Context Protocol (MCP) server declares `_meta` for each tool in its `tools/list` response. Claude Code filters it before it appears on the `tools` entries of `McpServerStatus` (Agent SDK v0.3.280 or later, and only when the `init` system message's `capabilities` lists `mcp_tool_ui_meta_v1`). Here are three tools from one server.

**Tool A**

```json
{ "ui": { "resourceUri": "ui://charts/sales", "visibility": ["model", "app"], "theme": "dark" } }
```

The URI starts with `ui://`, `visibility` lists only `"model"` and `"app"`, and the serialized object is within the 4,096-character limit. All three checks pass, so `ui` arrives unchanged, `theme` included. The URI names an MCP Apps UI resource, which the application fetches with `readMcpResource()` and renders itself.

**Tool B**

```json
{ "ui": { "resourceUri": "ui://charts/costs", "visibility": ["app", "admin"] } }
```

The URI is valid, but `"admin"` fails the `visibility` check, and one failure is enough. The application receives at most `{ "ui": { "visibility": ["app"] } }`, with no URI to fetch. A `ui` that holds only `visibility` when the server declared `ui.resourceUri` signals a failed check, and comparing the `tools/list` response against the three checks shows which one.

**Tool C**

```json
{ "ui/resourceUri": "https://example.com/chart.html" }
```

This is the older top-level spelling of `ui.resourceUri`. It must be a string that starts with `ui://` and is at most 4,096 characters, so Claude Code drops this `https://` value. No `ui` member and no `ui/resourceUri` string remain, so Tool C's entry has no `_meta` at all.